**Q: Pasted a stack trace into agent view and it turned into `[Pasted text #1]`. Did my trace get cut off?**

Nothing was lost. In the dispatch input of Claude Code's agent view (research preview, opened with `claude agents`), pasted text that is longer than 800 characters, or more than three lines, collapses into a `[Pasted text #N]` placeholder so the input stays on one line. When you dispatch the new background session, the full text is sent.

If you want to read or edit the trace before sending it, paste the same text a second time. The placeholder then expands back into the input as ordinary editable text.